**Q: With several custom tool calls in one Claude Managed Agents session, how does my reply get matched to the right one? I'm on PHP and was about to write `tool_use_id`.**

The key in PHP is the camelCase `'customToolUseID'`. Set it to the `id` of the `agent.custom_tool_use` event that you are answering, inside an event whose type is `user.custom_tool_result`:

```php
// $event is the agent.custom_tool_use event
$client->beta->sessions->events->send(
    $session->id,
    events: [[
        'type' => 'user.custom_tool_result',
        'customToolUseID' => $event->id,
        'content' => [['type' => 'text', 'text' => 'Cache cleared.']],
    ]],
);
```

That ID links the result to its call. Before sending, check the call's `evaluated_permission`. A call marked `ask` needs confirmation before the tool runs, and a call marked `deny` is never run or answered.